An in-house attorney at a software company subscribes to law-firm blogs and industry newsletters alongside official feeds. When a newsletter reports an agency action, he wants it marked as somebody's account of the action.

The `reg-feed-watcher` skill in anthropics/claude-for-legal (regulatory-legal plugin) treats commentators and aggregators as secondary sources, since they report on primary regulatory action without being the primary source. It names IAPP, FPF, Hogan Lovells, Covington, Lexology, JD Supra, Artificial Lawyer, LawSites and similar outlets. Their items carry a `[secondary source]` tag in addition to the feed-name tag:

```
[IAPP Daily Dashboard] [secondary source]
```

When such an item describes a regulator action, the digest adds a "→ Trace to primary:" note. It links to the regulator's site if known, and otherwise says "find on <regulator>.gov before relying".